**I'm writing grader instructions for Claude's legal summaries and need crisp definitions. What should reviewers check under "legal precision" and under "bias and fairness"?**

For legal precision, reviewers look at terminology and references. The legal terms must be correct, and so must any reference to a statute, a case or a regulation, all aligned with legal standards. A summary that cites the wrong regulation falls short here.

For bias and fairness, reviewers look at how the summary portrays the legal arguments and positions. The depiction should be unbiased and fair. A summary that slants the description of a dispute toward one side misses this criterion.

Both belong to a set of six suggested criteria for assessing Claude's legal summarization. The other four are factual correctness, conciseness, consistency and readability.